A pottery-supply shop has a glaze-mixing helper that calls Claude Sonnet 5.6 through Amazon Bedrock. Its developer assumes that such a recent starting model makes the move to Claude Opus 5.6 purely a matter of code, and plans to ship it in an afternoon.

One prerequisite sits outside the request code: Claude Opus 5.6 has a data retention requirement. Two groups must meet it: organizations that have ZDR (zero data retention), and anyone who reaches the model through a cloud platform. The shop belongs to the second group because it uses Amazon Bedrock.

The starting model makes no difference to this step. Many migration steps apply only to certain models, but this one holds equally for Claude Sonnet 5.6, Claude Opus 5.5, Claude Opus 4.1, and every model in between. The developer should meet the requirement as part of the migration, alongside updating the model ID.